At a marketing agency, Aiko looks after an internal writing tool built on Claude. The settings screen shows "Connected to:" followed by a company label that someone typed in by hand, and it goes stale whenever a colleague swaps the API key.

The label can come from the Claude API instead. The Get Current Organization endpoint, `GET /v1/organizations/me`, returns an `OrganizationInfo` object for the organization associated with the key in use. Its `name` field is a string containing the name of that organization, so it suits a screen that people read.

```json
{
  "id": "12345678-1234-5678-1234-567812345678",
  "name": "Organization Name",
  "type": "organization"
}
```

In this sample reply, `name` is `"Organization Name"`. Aiko has the tool call the endpoint with the current key and print `name` after "Connected to:".